**My rule of thumb is that a million tokens holds about 750,000 words. Can I size documents for Claude Sonnet 5.5 that way?**

That estimate describes Claude models from before Claude Opus 4.7. The current tokenizer, which turns text into tokens, was introduced with Claude Opus 4.7, and on it 1M tokens comes to roughly 555k words, or about 2.5M Unicode characters.

For the 1M-token context window of Claude Sonnet 5.5, plan around the 555k figure. A collection of 700,000 words would sit within the older estimate of about 750k words but exceed the current one. Both numbers are approximations, so leave some margin when your text is close to the limit.